When should a linked customer be sent through linking again in Claude Platform Linked billing (beta)? Before their refresh token runs out, which is 1 year after the code exchange at the latest, however often you refreshed in between. You don't have to guess at lifetimes, because each refresh response states them as numbers of seconds. The access token's lifetime is in `expires_in`, and the value to watch for the relinking deadline is `refresh_token_expires_in`.